**We've submitted our DMCA counter-notice to the host. Does the ip-legal plugin keep any record afterward, and what goes in it?**

It does. After submission, the takedown skill in the ip-legal plugin of Anthropic's claude-for-legal repository directs Claude to write a record here:

```
<matter-folder>/takedown/<slug>/counter-submission.md
```

The record lists the service provider, the date submitted and the confirmation ID. It also holds the calendared end date of the 10–14 business-day watch window, the period in which the original sender can sue and keep the content down. Three forward-looking items complete it: a watch for a suit filing in the claimant's district, a plan for the case where the content is restored, and a plan for the case where suit is filed.